Halfway through a shift, a hotel reservations agent inherits a long back-and-forth with a guest about a changed booking. She needs to read what has been said and then answer, and she asks whether Claude's link to her help desk reaches the conversation itself as well as the ticket record. The Zoho Desk plugin for Claude offers four MCP tools for replies and ticket conversations. Three of them retrieve: `getThreads`, `getThread` and `getTicketConversations`. The fourth, `sendReply`, is the one for sending a reply. The plugin, listed in the Claude marketplace as "Zoho Desk MCP for Customer Support Automation", keeps these separate from its comment tools, so a reply corresponds to `sendReply` and a comment on the ticket corresponds to `createTicketComment`.